To try rewritten instructions on a tenth of her users, the developer of a meal-kit support bot keeps two near-identical agents, "support" and "support-new", and copies edits between them. The copies keep drifting apart.

Claude Managed Agents (beta) makes the duplicate unnecessary, because agents are versioned resources and a session (an agent instance within an environment) can be pinned to one version. Passing the agent ID as a string gives the latest version. Passing an object with `type`, `id` and `version` selects an exact one. In Python:

```python
pinned_session = client.beta.sessions.create(
    agent={"type": "agent", "id": agent.id, "version": 1},
    environment_id=environment.id,
)
```

Her routing code can put `"version": 1` in the object for most customers and the newer version number for the trial group. Pinning controls exactly which version runs, so she can stage the rollout of a new version independently and widen it when she is ready.